The file check feature of Inference hooks gives a Claude Enterprise organization a decision point on claude.ai uploads. Anthropic sends details of the uploaded file to the organization's AI security server, and that server can allow or deny the upload before the file is stored or reaches Claude. File checks are in beta. They aren't open to every Enterprise organization: those on a HIPAA-ready Enterprise plan, among others, can't use them.